**Q: A Claude Desktop diagnostic report warns that our Console organization is missing from `forceLoginOrgUUID`. Sign-in works fine. Can I ignore it?**

**A:** Don't ignore it. Claude Desktop v4.16336.0 (2026-11-03) added that warning for third-party (3P) deployments. It appears in the app's log and in the diagnostic report when the organization of a Claude Console sign-in is missing from the `forceLoginOrgUUID` list in a device profile. In that version it was only a warning, but the release notes said that a coming release would allow only listed organizations. Add your Console organization's ID to the `forceLoginOrgUUID` list so that the sign-in is still allowed once that rule applies.